**Q: I saved an advisor model in Claude Code a while ago, and it never seems to be consulted. Our settings restrict which models we can use. Could those be related?**

They can be. The advisor is the second model that Claude consults during a task, and Claude Code doesn't invoke a saved advisor that an `availableModels` allowlist in your settings excludes. Having the model saved as your default doesn't override the allowlist.

To use the advisor in that situation, pick a model that the allowlist permits:

```
/advisor
```

With no arguments, the command opens a picker of available advisor models. The advisor is deprecated and turns off in January 2027.